Ines operates a Model Context Protocol (MCP) server that her agency set up some time ago and has not touched since. Checking how clients connect to it, she finds it still uses the older of the protocol's HTTP-based connection methods.

That method is the HTTP+SSE transport, deprecated in MCP specification revision 2025-03-26. The migration path is the Streamable HTTP transport.

Timing makes this one urgent. The earliest removal of HTTP+SSE is the first revision released on or after 2026-09-03, well ahead of the 2027-07-28 threshold that applies to Roots, Sampling, Logging and Dynamic Client Registration. Earliest removal means eligibility only, and the Core Maintainers may remove the transport later. Still, existing implementations like Ines's SHOULD migrate to Streamable HTTP before that point, and new ones SHOULD NOT adopt HTTP+SSE.